**Q: REST habits told me that run history would sit underneath the deployment's URL, next to pause and run. Where does Claude Managed Agents actually keep it?**

Run records have their own top-level path, `/v1/deployment_runs`. A deployment run is the record written for each attempt, scheduled or manual, to trigger a scheduled deployment in the Managed Agents beta. Two read operations are available:

```
GET /v1/deployment_runs?deployment_id=...      ListDeploymentRuns
GET /v1/deployment_runs/{deployment_run_id}    GetDeploymentRun
```

The list call picks the deployment through the `deployment_id` query parameter, which takes the `depl_` ID. It is paginated and accepts `has_error=true` to return failures. The single-record call takes the run's own `drun_` ID in the path. Don't confuse these with `POST /v1/deployments/{deployment_id}/run`, which triggers a new run.